**If a government asks Anthropic for my data, will I always find out? A friend told me companies never tell you.**

Neither "always" nor "never" describes Anthropic's policy. Its default is to notify users when a government requests their data. Notice can be withheld when Anthropic believes it is legally prohibited from giving it, or when other rare exceptions apply. Those exceptions include situations where a child is at risk of harm and cases of emergency. The word "including" in the policy means that these two are examples of rare exceptions and not necessarily the only ones.